Marcus checked out a teammate's branch to add a small fix and asked Claude Code to send it up, but nothing was committed or pushed. The same thing happened last week in a private repository where a new `.env` file was lying around.

`/ship`, the command that can commit, push, and open a pull request, holds back in both cases. It doesn't commit or push your work itself when someone else's pull request is open for the branch. In a repository that isn't public, it doesn't commit or push anything itself when an uncommitted file's name suggests a secret. It checks only file names, not contents.

This doesn't guarantee that commits stay local. If a watch follows (Claude's ongoing work on the pull request), unpushed commits can go up with Claude's next push. Marcus should move commits that aren't ready to another branch first.